**I keep `permissions` and `domain` in `_meta.ui` on my `resources/list` entry and just added `csp` on the `resources/read` result to embed a site. Claude merges the two, doesn't it?**

It doesn't. If you set `_meta.ui` on the content item that your `resources/read` handler returns, Claude ignores `_meta.ui` on the `resources/list` entry. With your current split, the `permissions` and `domain` values on the list entry are being ignored.

For an MCP App, put the `_meta.ui` fields `csp`, `domain`, and `permissions` together on the content item. That is also where you declare the origins of embedded sites, the websites your view loads in an `<iframe>`, with one entry per origin in `_meta.ui.csp.frameDomains` on the view's `ui://` resource.